**What moment a chat message's timestamp marks**

An assistant reply returned by `GET /v1/compliance/apps/chats/{claude_chat_id}/messages` in the Claude Compliance API is stamped with the moment its final content block was completed. A human message is stamped with the moment the user sent it. Both times are reported in the same date-time field, `created_at`, on each entry of the `chat_messages` array.